**I'm looking at Chain 4 in the claude-for-manufacturing plugin. I assume there's some adapter that converts the diagnosis output into whatever the report needs?**

There isn't one, and the design forbids it. Chain 4, breakdown to next report, connects the `breakdown-diagnosis` skill to the `daily-production-report` skill, and its build note says that `breakdown-diagnosis` must emit a downtime record "in exactly the shape `daily-production-report` consumes, with no transformation step in between". The build note also sets the order of work: the schema is to be defined before either skill is built. The downtime record contract (`downtime-record.md` in anthropics/claude-plugins-official) exists to satisfy that requirement, and it calls the build note unusually direct on this point.